**Choosing or switching models in a desktop session**

When starting a Claude Code session in the Claude desktop app, you select a model after choosing an environment and folder. Should you want a different one afterward, the same control handles the switch. Look beneath the prompt box in the Code tab, toward the right-hand end of that row, for the model picker.